# Worked example: researching similar trials with the clinical-trial-protocol-skill

Suppose a clinical researcher has the clinical-trial-protocol-skill from Anthropic's anthropics/healthcare repository and types "Research similar trials for pembrolizumab." The request follows the pattern "Research similar trials for [intervention]" in the skill's description. That description also names "Create a clinical trial protocol", "Generate protocol for [device/drug]", "Help me design a clinical study" and work on FDA submission documentation for investigational products. The researcher chooses Research Only Mode.

In Step 0, Initialize Intervention, the skill collects information on the drug. The researcher may supply substantial documentation, technical specifications or research data at this point. That material is preserved in the `initial_context` field of `intervention_metadata.json`, where later steps reference it for more informed protocol development.

Step 1, Research Similar Protocols, looks for similar trials, FDA guidance and published protocols. The clinical trials MCP server provides the `search_clinical_trials` tool, and a search could set `intervention` to "pembrolizumab" and `phase` to "3". The other accepted phases are "1", "2", "4" and "early_phase1". If `status` is left unset it defaults to "recruiting", so finished studies call for "completed"; "active" and "all" are the remaining options. The parameters `condition`, `sponsor` and `location` offer further ways to search. A search returns up to 25 results unless `max_results` is changed, and the maximum is 100.

For a closer look at one trial, the same server's `get_trial_details` tool takes the trial's identifier as `nct_id`, in a form such as "NCT04267848". It returns eligibility criteria, outcomes, study design and contact information.

The mode ends with its deliverable, a comprehensive research summary in a formatted .md artifact.